`client.beta.messages.thread(...)` in the Python `anthropic` SDK (2.2.0 or later) builds a helper for a message thread, the beta Claude Messages API feature that keeps a conversation on the server. The call sends no request. The first `thread.send` creates the thread, and later calls continue it. A reply's `content` blocks are read as in any message.

```python
import anthropic

client = anthropic.Anthropic()
thread = client.beta.messages.thread(
    model="claude-opus-5-6",
    max_tokens=16000,
    system="You are a support agent for Acme. Keep replies short.",
)
thread.send({"role": "user", "content": "Hi! I have a question about an order."})
reply = thread.send({"role": "user", "content": "How long does standard shipping take?"})
for block in reply.content:
    if block.type == "text":
        print(block.text)
```